**Test connection failed for my self-hosted instance in Claude Tag, but I'm sure the key is good. Am I blocked from saving?**

You aren't blocked. Where a Claude Tag connect form has a **Test connection** button, the test can run against the service's default host instead of the host you typed. A key for a regional or self-hosted instance can therefore fail the test and still work. Confirm that your instance's API host has replaced the prefilled one under **Allowed websites**, then save the connector despite the failed test. Once saved, the credential is sent only to the hosts you listed in that field.